**How to send search results in a user message with the Claude Messages API (Python SDK)**

A `search_result` block is a piece of your own text labeled with a `source` and a `title` so that Claude can cite it. Custom tools can return these blocks, but the Messages API also accepts them as top-level content, placed straight into a user message. The feature is stable and supports `claude-opus-5-6`, the model used here.

1. Import `SearchResultBlockParam` and `TextBlockParam` from `anthropic.types`.
2. Build one search result block per document, with citations switched on.
3. Add the question as a text block in the same `content` list.

```python
from anthropic import Anthropic
from anthropic.types import TextBlockParam, SearchResultBlockParam

client = Anthropic()

response = client.messages.create(
    model="claude-opus-5-6",
    max_tokens=1024,
    messages=[
        {
            "role": "user",
            "content": [
                SearchResultBlockParam(
                    type="search_result",
                    source="https://docs.company.com/api-reference",
                    title="API Reference - Authentication",
                    content=[
                        TextBlockParam(
                            type="text",
                            text="All API requests must include an API key in the Authorization header.",
                        )
                    ],
                    citations={"enabled": True},
                ),
                TextBlockParam(type="text", text="How do I authenticate API requests?"),
            ],
        }
    ],
)

print(response)
```

The request defines no tools, because nothing is retrieved during the call. More search results can be listed before the question in the same way.

With `citations={"enabled": True}` set, Claude Opus 5.6 (`claude-opus-5-6`) attaches citations automatically when it uses information from a result, just as it does for results delivered in a tool result. Citations are off by default, so the setting has to be explicit.

Expect the answer's `content` to arrive as several `text` blocks. A block that relies on a search result has a `citations` array, and a linking phrase between two cited blocks can come without one. Code that displays the answer should handle both kinds.